Diego freelances for a client whose developers all use a coding agent other than Claude Code. He wants guided help building a Model Context Protocol (MCP) server, but the install instructions he found for the `mcp-server-dev` plugin use Claude Code's `/plugin` commands.

The plugin's skills follow the open Agent Skills format, so they work with any agent that implements that standard. Diego has two ways to get them. He can first look in his agent's skills or extensions catalog. Alternatively, he can clone the skill directories from the `anthropics/claude-plugins-official` repository on GitHub, where they sit under `plugins/mcp-server-dev/skills`, into his agent's skills location. Each directory consists of a `SKILL.md` file plus a `references/` folder, and both parts go along, because the agent reads the reference material on demand.